**Q: I have a dozen ideas for Claude skills. How do I tell which ones are worth building?**

Test each idea against three qualities. Claude Academy's AI Fluency for Scientists (beta) course says a well-scoped skill, meaning a set of written instructions that Claude opens when a job matches it, should be:

- **Useful.** The job is one you need done, and need done often.
- **A good use of what AI can do.** It draws on strengths such as reading, sorting, reshaping and drafting.
- **Verifiable.** You have a way to check whether the result is right.

Keep the ideas that pass all three. A skill that reshapes a plate-reader export qualifies because you need it after each run, reshaping is quick for an AI, and you can spot-check the values. The course calls scoping a bit of an art.